Building a transcript of a test conversation calls for two values per turn: the speaker's role and the reply itself. When the conversation runs on the Claude API through an official OpenAI SDK, Anthropic's compatibility layer supplies both in their usual OpenAI locations with full support. The role is in `choices[].message.role`, and Claude's reply is in `choices[].message.content`. Because the array has exactly one item, Python OpenAI SDK code reaches the reply as `response.choices[0].message.content`.